Mei runs an evening workshop where beginners install Claude Code on their own Windows laptops. Three hands go up with three different problems.

One student sees `The process cannot access the file ... because it is being used by another process`. Mei tells him to clear the downloads folder and retry.

Another gets `running scripts is disabled on this system`, an error that can also appear as `PSSecurityException`. The fix for both wordings is to allow the npm shims to run; these are the small launcher scripts that npm creates for a command.

The third student ran the install command, watched script text scroll past and found that nothing was installed. On Windows, when the install command prints script text and installs nothing, the answer is to run the complete install command, so Mei has her copy the whole line again.